`SetEvent()`, the method that registers an event listener on a Zoom Windows Meeting SDK controller, is optional for some features, according to the Zoom plugin's guide (partner-built, in Anthropic's knowledge-work-plugins repository). The guide's example is `IMeetingChatController`: an app that only sends chat messages, and does not receive them, can call `SendChatTo()` with no listener registered.

```cpp
IMeetingChatController* chatCtrl = meetingService->GetMeetingChatController();
// Don't need SetEvent() if you only send messages, don't receive
chatCtrl->SendChatTo(L"everyone", L"Hello");
```